An MCP server that a user had configured can be gone the next time Claude Code starts, with no error or explanation, if a new organization policy now blocks it. The only symptom is its absence from `claude mcp list` and `/mcp`. Since the user has no signal linking the disappearance to policy, administrators should announce the blocked servers to the people affected as part of each restriction's rollout.